**Q: My frontend and backend live in separate repos, and a change I'm making touches both. How do I let Claude Code see the second one?**

Use the `--add-dir` flag when you launch Claude Code, or the `/add-dir` command, its slash-command equivalent. Either one gives Claude both access to additional folders and permissions for them, which is what cross-repository work needs. In your case, you could work from the frontend repository and add the backend folder. If your team needs the same extra folders all the time, you don't have to add them again in each session: put `"additionalDirectories"` in the team's `settings.json` and those folders are always included.